**Q: The /draft-response skill in Anthropic's customer-support plugin mentions things like ~~email and ~~chat. What are those, and what does it look for in them?**

They are placeholders naming where background can come from in the skill's research step, which tells Claude to gather relevant material from whatever is available. From ~~email, it seeks previous correspondence with the customer on the topic, commitments or timelines already shared, and the tone and style of the thread. From ~~chat, it seeks internal discussions, guidance from product, engineering or leadership, and how similar situations were handled. From ~~knowledge base, it seeks official documentation or help articles, product roadmap information if shareable, and policy or process documentation. The skill points to CONNECTORS.md for unfamiliar placeholders.